**When I open `/model` in Claude Code's fullscreen mode, the chat behind it goes dim, and I'd like to keep reading it. Any way to switch that off?**

Set `CLAUDE_CODE_DIM_BEHIND_DIALOGS` to `0`. In fullscreen rendering, that keeps the conversation at full brightness behind command dialogs such as `/model`.

```bash
export CLAUDE_CODE_DIM_BEHIND_DIALOGS="0"
claude
```

The value `1` asks for dimming, with one exception: Claude Code doesn't dim when `CLAUDE_CODE_ACCESSIBILITY` is `1`. The variable needs Claude Code v2.1.346 or later. To keep the choice for every session, add the `export` line to `~/.bashrc`, `~/.zshrc`, or your shell's profile file.